# Review comments on a proxy allowlist change for Claude Code

**Context from the author:** Developers install Claude Code with bun, with no internal registry mirror. Model requests go through an LLM gateway set with `ANTHROPIC_BASE_URL`, and several developers use fast mode. These are the lines being changed:

```diff
- api.anthropic.com
- registry.npmjs.org
+ formulae.brew.sh
+ browser-intake-us5-datadoghq.com
```

**On removing `api.anthropic.com`: please restore.** The gateway doesn't carry every request. When Claude Code sends its fast mode availability check, the check travels to `api.anthropic.com` by way of whatever HTTP proxy is configured, and it is never sent to the gateway. With fast mode in use, the proxy has to keep this host reachable.

**On removing `registry.npmjs.org`: please restore.** Installs through bun or npm pull Claude Code from this registry unless the organization mirrors it, and we don't. What npm installs and self-managed binary distributions do save is the native installer and auto-updater traffic to `downloads.claude.ai`. Every other host use applies however Claude Code was installed.

**On adding `formulae.brew.sh`: unnecessary.** Claude Code checks this host for updates only on Homebrew installs. Our bun installs won't contact it, and neither would any other non-Homebrew method.

**On adding `browser-intake-us5-datadoghq.com`: optional, suggest dropping.** This host takes operational error reports. Claude Code sends them only when the CLI uses the Anthropic API directly and a server-side rollout gate has them enabled. If we want the reports explicitly off, setting `DISABLE_ERROR_REPORTING` does that, and so does `DISABLE_TELEMETRY`.